`/claude-api migrate` follows `/claude-api build-eval` under one specific condition: the eval was built because the Claude app is moving to a newer model, and that move has not yet been made. Both commands are workflows of the claude-api skill. At handover, the build workflow summarizes where each artifact lives and what the baseline score was, and then points a user in this situation to `/claude-api migrate`.